**Q: Would moving to Amazon Bedrock get around the PHI restriction on Enterprise Frontier Safeguards? We have a BAA with Anthropic.**

It wouldn't. With a Business Associate Agreement (BAA) with Anthropic, Enterprise Frontier Safeguards (EFS, in beta) is not currently available on Amazon Bedrock, and the same goes for Claude Models on Google Cloud (Google managed). The remaining platforms have a limit tied to protected health information (PHI). On Claude Platform, Claude Platform on AWS and Claude Models on Google Cloud (Anthropic managed), accepting the terms grants EFS access only to organizations that don't process PHI. Holding a BAA doesn't lift that limit, so an organization that processes PHI gets no EFS access on those three platforms.